**I'm new to this. I ran `claude mcp add --web` with my own server's URL and got a form on claude.ai instead of a Connect button. Should I just submit it?**

Look it over first. The form appears because Claude Code didn't match your address to a verified listing in the Anthropic Directory, so you have two things to do on claude.ai: add the connector (the claude.ai term for an MCP server on your account), then connect it. Before adding, confirm that the name and address on the form are right and that you trust the server.

This applies on Pro, Max, and Ultra plans with Claude Code v2.1.330 or later. On Team and Enterprise plans (v2.1.332 or later), the command stops for an address that is neither verified nor already added by the organization.